**We'd like to pause all scheduled tasks in Claude Desktop on 3P for a while. Will we lose them, or anything else, by flipping the switch?**

The scheduled tasks themselves survive. When the managed-configuration key `scheduledTasksEnabled` is off, existing scheduled tasks are kept, not deleted, and they run again once the key is turned back on.

Check your retention settings first, though. While the key is off, those scheduled tasks no longer keep their project's chats and tasks from being deleted under a retention period. If your organization has one, chats and tasks in a project with a scheduled task can be deleted during the pause, even though the scheduled task stays in place.